A scheduled deployment in Claude Managed Agents (beta header `managed-agents-2026-04-01`) runs an agent on a recurring cron schedule, and every firing creates a session autonomously. The number of these deployments is limited per organization, with a maximum of 1000. An organization that needs to go beyond 1000 scheduled deployments can contact Anthropic support to ask for more.